Dana runs IT for a regional transit agency and owns its Claude for Government organization. Each month her director asks how much the staff use Claude and how fast the agency is going through its credits, and Dana has been piecing together an answer from informal team check-ins.

The Analytics page in the Claude for Government organization admin portal is built for organization owners with exactly that question. She reaches it at **Usage > Analytics**. The page shows requests, tokens, spend, active users, top users, and credit balance over time across the organization. Spend figures and the credit panel appear only in the **Self-managed tiers** view, not in **Anthropic-managed tiers**. For the monthly report, Dana can download the data as CSV files and attach the numbers directly instead of estimating them.